To give up on a slow Claude API attempt after one or two minutes rather than the default 10, pass the Anthropic TypeScript SDK a limit in milliseconds: `60 * 1000` is one minute. The limit counts per attempt and can be placed on the client or on one request. Supplying it also switches off the check in which the SDK refuses long non-streaming requests. The option is called `timeout`.

```typescript
const client = new Anthropic({ timeout: 60 * 1000 });

const params: Anthropic.MessageCreateParams = {
  max_tokens: 1024,
  messages: [{ role: "user", content: "Draft a release note" }],
  model: "claude-opus-5-6"
};

await client.messages.create(params, { timeout: 120 * 1000 });
```